# How to install the Operations plugin and run `/status-report`

`/status-report` produces a status report for leadership or stakeholders, with KPIs, risks and action items. It ships in the Operations plugin, which Anthropic publishes in the GitHub repository anthropics/knowledge-work-plugins.

**Step 1: Choose where to run it.** The Operations plugin is designed primarily for Cowork, Anthropic's agentic desktop application. It also works in Claude Code.

**Step 2: Install the plugin.** Add the repository as a plugin marketplace first, then install the plugin from it:

```bash
claude plugin marketplace add anthropics/knowledge-work-plugins
claude plugin install operations@knowledge-work-plugins
```

**Step 3: Pick the period and the subject.** The command's argument hint has two parts:

```
[weekly | monthly | quarterly] [project or team]
```

The first part sets the reporting period, and the second names what the report covers. For a hypothetical project called Warehouse Move, a monthly report would be requested like this:

```
/status-report monthly Warehouse Move
```

**Step 4: Supply the material, or let a tracker supply it.** The plugin's commands work standalone when you provide context and details yourself. They can also draw on MCP connectors, which link Claude to your other tools. When a project tracker is connected, the status-report skill instructs Claude to pull project status, completed items and upcoming milestones automatically. Under the same condition, it tells Claude to identify items that are at risk and tasks that are overdue. These instructions apply only if the tracker connector is in place.